**Someone on my team archived one of our memory stores in the Claude API beta. What can we still do with it?**

You keep read and cleanup access, but nothing that adds or changes content. With an archived memory store (a workspace-scoped container for agent memories), these operations still work:

- reading its memories
- deleting its memories
- redacting versions of those memories
- deleting the store itself

These are blocked:

- attaching the store to new Managed Agents sessions
- creating or updating memories in it
- updating the store

Archiving can't be undone, so those restrictions are permanent. The store's `archived_at` field shows when it happened, in RFC 3339.